# An annotated Azure CLI script for Entra Workload Identity and the Claude API

This script covers the Azure CLI portion of preparing Azure Kubernetes Service (AKS) for Workload Identity Federation with the Claude API. It assumes a Kubernetes service account named `claude-inference` in the namespace `inference`.

```bash
# Step 1
az aks update --resource-group <RESOURCE_GROUP> --name <CLUSTER_NAME> \
  --enable-oidc-issuer --enable-workload-identity
AKS_OIDC_ISSUER=$(az aks show --resource-group <RESOURCE_GROUP> --name <CLUSTER_NAME> \
  --query oidcIssuerProfile.issuerUrl -o tsv)

# Step 2
az identity create --resource-group <RESOURCE_GROUP> \
  --name claude-inference-identity --location <LOCATION>
IDENTITY_CLIENT_ID=$(az identity show --resource-group <RESOURCE_GROUP> \
  --name claude-inference-identity --query clientId -o tsv)
IDENTITY_OBJECT_ID=$(az identity show --resource-group <RESOURCE_GROUP> \
  --name claude-inference-identity --query principalId -o tsv)

# Step 3 happens in Kubernetes: create the annotated service account.

# Step 4
az identity federated-credential create --resource-group <RESOURCE_GROUP> \
  --identity-name claude-inference-identity --name claude-inference-aks \
  --issuer "$AKS_OIDC_ISSUER" \
  --subject system:serviceaccount:inference:claude-inference \
  --audience api://AzureADTokenExchange
```

Step 1 turns on the cluster's OIDC issuer and workload identity. It also installs the `azure-workload-identity` mutating webhook, so nothing in the script deploys it. A manual webhook deployment is needed only on clusters that are not AKS. The issuer URL is saved because step 4 uses it.

Step 2 captures two IDs with separate jobs. `IDENTITY_CLIENT_ID` goes into the service account annotation, reaches the pod as `AZURE_CLIENT_ID`, and appears in the v2.0 Entra token as `azp`. `IDENTITY_OBJECT_ID`, the Object (principal) ID, fills both `sub` and `oid` in that token, and the Anthropic federation rule matches on `oid`.

Step 4 binds the managed identity to exactly one service account, the one written in `--subject`, for tokens signed by this cluster's issuer.

Two steps follow the script. Step 5 labels the pod and sets its service account. Step 6 fetches a sample Entra token from a labeled pod and decodes it.